**Q: Valid values for `model` in a Claude Code subagent file?**

Three kinds of value work in the definition's `model` field:

* **An alias**: `sonnet`, `opus`, `haiku`, or `fable`.
* **A full model ID**: anything the `--model` flag accepts, for instance `claude-opus-5-5` or `claude-sonnet-5`.
* **`inherit`**: the model of the main conversation. For a nested subagent, one spawned by another subagent, it means the spawning subagent's model instead.

This definition pins an exact version with a full ID:

```yaml
---
name: repo-auditor
description: Audits a large repository and reports what it finds
model: claude-sonnet-5
---
```

Swap in `model: inherit` to follow whichever conversation starts it.